`messages` and `output_format` divide the work in Claude Platform's Python SDK example of classification with structured outputs (responses that follow a schema). The feedback travels in `messages` as a plain user message, and the Pydantic class given to `output_format` sets the form of the answer. The example calls `claude-opus-5-6` with `max_tokens=1024`.

```python
from pydantic import BaseModel

client = Anthropic()


class Classification(BaseModel):
    category: str
    confidence: float
    tags: list[str]
    sentiment: str


feedback_text = "Great product, but the delivery was slow."
response = client.messages.parse(
    model="claude-opus-5-6",
    max_tokens=1024,
    output_format=Classification,
    messages=[{"role": "user", "content": f"Classify this feedback: {feedback_text}"}],
)
```